"thinking blocks may only be in `assistant` messages" is the Claude API's complaint about a misplaced thinking block, a content block from Claude's reasoning. In full, the 400 `invalid_request_error` reads:

```text
messages.{i}.content: thinking blocks may only be in `assistant` messages
```

It means that such a block ended up inside a `user` message. Find the assistant message that originally held the block and put it back there.